What must a First Notice of Loss (FNOL) capture at the made-up insurer Acme Insurance, and which extra documents does each claim type need? The fictional company's sample manual answers in two steps. Universal intake requirements for all claim types come first, followed by additional documentation per type, beginning with collision and comprehensive claims, where a repair estimate or independent appraisal is one listed item. Both lists belong to Section 2, "Claim Intake & Documentation Requirements", of the manual in the `cost_optimization/assets` folder of Anthropic's Claude Cookbooks.